Losing the connection right after the egress policy tightens, or after the network team shuts the direct route to Anthropic, is what happens to a Claude Enterprise MCP tunnel client with no forward proxy address set. Up to that moment the client talks to Anthropic directly, bypassing the network's HTTP forward proxy. That direct connection satisfies the connection checks in Verify, so a pass there can't be read as proof of proxy use. Leave the direct route in place until the client's `doctor` command shows the forward proxy in use.